The owner of a bike-shop fitting assistant asks for proof that uploading only new messages made the chat faster. The developer's usual tool is a probe that times a single standalone request over and over.

A probe of that kind can't measure a Claude API message thread, the feature that lets calls after a conversation's first send just their new messages. Each continue, meaning a follow-up call on the thread, needs the ID of the last response, so a follow-up exists only as part of a running conversation.

The timing is done over whole conversations, either on an eval or in the application's own timing. The developer plays complete fitting sessions through a threaded build and an unthreaded build, keeps prompt caching on in both, and reads time to first token over the calls after the first.